To get a Zoom Video SDK token, a desktop app on macOS has to know which URL to fetch it from. That address is found in the backend deployment config belonging to the developer. In the macOS environment variables reference of the Zoom plugin for Claude, a partner-built plugin in the GitHub repository anthropics/knowledge-work-plugins, the variable that stores this URL is `VIDEO_SDK_TOKEN_ENDPOINT`, and it is one of the three listed as required.